Some teams keep their knowledge content somewhere other than Zoom but still need it kept in sync so that Zoom Virtual Agent responses can draw on it. For that situation, the partner-built Zoom plugin for Claude, found in the anthropics/knowledge-work-plugins repository on GitHub, offers a dedicated flow. That use case is named "Virtual Agent Knowledge Base Sync Pipeline".